**Do I still have to quit and relaunch Claude Code every time I edit a subagent file?**

Usually not. Claude Code watches `~/.claude/agents/` and `.claude/agents/`. When you add or edit a subagent file on disk, or have Claude write one for you, the change is detected within a few seconds, and the next delegation uses the updated definition.

Two situations still call for a restart:

- **Added directories.** The `.claude/agents/` folder inside a directory that you added with `--add-dir` or `/add-dir` isn't watched. After adding or editing a subagent there, restart to load the change.
- **Sessions started with `--disable-slash-commands`.** These sessions don't watch the agent directories at all.